**Cleanup script for Claude skills: I want to prune an old version and nothing else. Which DELETE?**

The longer one. The Claude Platform Skills API has a Delete Version operation that removes one version of a skill, and it is separate from Delete Skill:

```
DELETE /v1/skills/{id}/versions/{version}
DELETE /v1/skills/{id}
```

The first line is Delete Version, which your script wants. The second is Delete Skill, which targets the skill itself. Both use the same HTTP method and begin with the same prefix, so make sure the script always appends `/versions/{version}`. To find candidates for pruning, it can call List Versions with `GET /v1/skills/{id}/versions` and then delete the chosen version by path.